A podcast producer notices that his editor shows up under her full name in the books but only as an email address in his payment app. He worries about counting her as two people. The year-end 1099 example in the tax-season-organizer skill of Anthropic's Small Business plugin handles this by cross-referencing QuickBooks vendors against PayPal recipients.

In the sample 2024 data, QuickBooks lists Jenna Torres at USD 8,400 and PayPal lists jenna.torres@email.com at USD 1,200. The example matches the email to the vendor name, notes "Same person — email match," and sums the payments into one total of USD 9,600. Payees who appear only in PayPal are kept on the list as well: Northwind Design, paid USD 2,100, is listed with the note "Not in QuickBooks; payee name unknown." The result is one row and one total per payee.